Passing a secret to a write-only argument doesn't keep it out of a saved plan if an ordinary variable supplies it. Terraform writes the value of every non-ephemeral variable into the plan it saves. In the Anthropic Terraform provider, write-only arguments have names ending in `_wo` and take secrets such as those of vault credentials or a deployment's GitHub repository. Each variable that feeds one of them needs this setting in its declaration:

```hcl
ephemeral = true
```